An administrator connects Claude to the facilities team's work-order system. He wants staff to confirm each time Claude creates an order, and he wants the delete function unavailable. For a connector that an administrator adds in Claude for Government, **Tool policy** handles both.

Under **Tool policy** on the Config page, he can switch individual tools on or off. A tool that is on needs approval each time Claude uses it, and no lasting approval is offered. A tool that is off is blocked. Users' controls for both are locked. He switches the create tool on and the delete tool off.

The rules reach only listed tools. Unlisted tools, including ones the server adds later, have no rule from the organization, and a tool with the **Widget tool** badge is treated as not listed while it is on.